**Scopes for Zoom channel activity logs and channel operations**

Reading a Zoom Team Chat channel's activity logs requires an admin-suffixed OAuth scope, the only one listed for that endpoint, whereas the channel operations endpoint accepts a scope with or without the suffix. The Zoom plugin's `granular-scopes.md` in anthropics/knowledge-work-plugins lists:

```
team_chat:read:list_channel_activity_logs:admin
team_chat:update:archive_channels
team_chat:update:archive_channels:admin
```

The top line is for "List channel activity logs", and the two `archive_channels` lines are for "Perform operations on channels".